**Where the data sits decides what a Claude setup is called**

Ask one question of any Claude workspace: who runs the storage that holds its encrypted prompts, responses and model reasoning? That material is called Sealed Safety Data, and its location separates several arrangements that are easy to confuse.

When Anthropic runs the storage, it is Anthropic-managed storage. The Claude Console shows such workspaces on the **Anthropic managed** card, which is where Claude models requiring 30-day data retention start by default. No workspace on this storage is on Enterprise Frontier Safeguards (EFS), the beta form of Zero Data Retention (ZDR) for eligible organizations.

When the bucket lives in your own cloud account, the arrangement is customer-owned storage, and the bucket a workspace uses for its Sealed Safety Data is its Safety data bucket. EFS cannot run without one.

Extra controls do not move a workspace from the first group to the second. Enterprise Data Controls let an EFS-eligible workspace that stays on Anthropic-managed storage bring a customer-managed key (CMEK). On Claude Platform, meaning the Claude API set up in the Claude Console, they also let it turn off Anthropic Human Review. Anthropic continues to hold the Sealed Safety Data either way, so the result is neither EFS nor ZDR.

Legacy ZDR is a different arrangement again. Once the API response has been returned, Anthropic stores no prompts or responses, apart from cases where that is needed to comply with law or combat misuse. Legacy ZDR has real-time safeguards but lacks automated safety monitoring, the systems that look for misuse patterns across many requests. EFS has that monitoring, and it analyzes data kept in your cloud account.